**Reference: Tools of the Celigo Connector for Claude**

The Celigo connector brings Celigo's automation platform, integrator.io, to Claude as a set of named tools. Its marketplace listing on claude.com shows 24 tool names. They are sorted below by the subject each name refers to.

*Flows, runs and errors.* Five tools have "flow" in their names: `list_flows`, `list_flow_runs`, `list_flow_errors`, `get_flow_error_retry_data` and `cancel_flow_run`. Two related tools concern jobs and logs: `list_current_jobs` and `list_execution_logs`.

*Resource listings.* Eight further tools list resources of different kinds:

- `list_connections`
- `list_apis`
- `list_exports`
- `list_environments`
- `list_file_definitions`
- `list_ai_agents`
- `list_guardrails`
- `list_audit_log_entries`

*EDI.* Electronic data interchange has two tools, and both are listing tools: `list_edi_profiles` and `list_edi_transactions`.

*Storage.* Storage also has a pair of tools. One is named for downloads, `get_storage_file_download_url`, and the other for uploads, `cancel_storage_upload`.

*Templates, schemas and skills.* This group holds `install_template`, `get_schema` and `get_skill`.

*Deletion.* The two tools that begin with "delete" are `delete_resource` and `delete_lookup_cache_data`.

Counted by group, the flow, job and log tools number seven, the resource listings eight, EDI and storage two each, templates, schemas and skills three, and deletion two.